**If I allowlist a command, are the server's environment variables locked down too?**

We allow `node server.js` in Claude Code's MCP allowlist. I figured that pins how the server starts, environment included. Right?

No, the environment isn't part of the match. When Claude Code checks a `serverCommand` entry, it compares the command and arguments but leaves the server's `env` block out. This entry therefore matches a server running that command with any `env` values at all:

```json
{ "serverCommand": ["node", "server.js"] }
```

That matters because certain environment variables alter what `node` loads at startup. If you want to control the `env` values as the administrator, define the server yourself in `managed-mcp.json`, the managed file that deploys a fixed set of MCP servers to every user.